A partner marketing manager notices that the sales team's weekly update mentions company events but never the new ebook or anything partners are hosting. Is it normal for such a briefing to start narrow? Adam Ward's experience at Anthropic shows one that did. His Claude-generated sales briefing, built with Claude Code, began with only the source of truth for events and webinars, because he wanted to start simple. Over time he worked with other teams across Anthropic marketing to enrich the data behind it. By the time of his August 24, 2026 article, the briefing included new content such as blog articles, ebooks, customer stories, and webinars, along with events from Anthropic's partner ecosystem.